**Prompt cache hits fell to zero after tuning the thinking budget**

*We had good cache hit rates on long Claude API conversations. Then a teammate added logic that raises `budget_tokens` for hard questions and lowers it for easy ones, turn by turn. Now we get no cache hits. The messages themselves haven't changed, so how could those be related?*

They're directly related. With extended thinking, the `budget_tokens` value counts as part of the cached prompt. Once the value changes, the cached messages no longer match and they miss, even though their text is identical. That is why your hits dropped to zero.

Remove the per-turn adjustment. Choose one `budget_tokens` value at the start and hold it constant for the entire conversation.